`RESUME-LINK-BROKEN` is a marker line printed by the scheduled repository reviewer notebook in the Claude Cookbook (Claude Agent SDK, Python) when continuity between the first review and its resumed follow-up fails. Any one of three conditions triggers it: the session ids differ, the prior review id was not echoed, or run 1 had findings and none were recalled.

```python
if second.session_id != first.session_id or not echoed or (prior_ids and not matched):
```

By design, the marker appears on a run that completed, so `REVIEW-CYCLE-COMPLETE` still prints as the closing line.